**Q: I've worked on developer productivity for years, and we used to celebrate tiny gains. How does Boris Cherny describe the change?**

Boris Cherny, creator of Claude Code at Anthropic, drew the same contrast in his Office Hours conversation with Spotify's Niklas Gustavsson. Back in the day, he said, a big win was a few percentage points, if a team was lucky enough to be able to measure it. At the time of the conversation, he said, people were seeing improvements of many dozens or hundreds of percentage points. Cherny split the measurement question into two parts: the improvement in productivity, and what it costs to get that improvement. Teams now want to attribute the gains, he said, by figuring out how many tokens and how many hours the work took and what the productive output was.